Priya is an Owner of the Claude Enterprise organization at an architecture practice. The finance lead, an admin, wants to ask Claude in a chat how the practice uses Claude, and Priya needs to know what to switch on.

The feature is Smart Reports MCP, in beta for eligible Claude Enterprise organizations as of Dec 17, 2026. Turning it on takes two steps, in order:

1. An Owner turns on Smart Reports MCP under Organization settings > Organization > Capabilities > Analytics.
2. Each person who wants to use it then turns it on under their own Settings > Capabilities.

Priya handles the first step, and the finance lead handles the second in his own settings. If he sees no usage figures that afternoon, the delay may be normal: after Smart Reports MCP is turned on, the organization's usage data can take a few days to show.